EU AI Act article numbers shifted during consolidation, according to Anthropic's AI governance triage instructions, which is why any precise cite to the Act should be checked against the Official Journal text. The wider point is that article numbers, annex references, subsection letters and paragraph numbers are the citations at greatest risk of fabrication and always need a primary source check. Claude is told to label such model-knowledge cites `[verify-pinpoint]`, a tier defined in the use-case-triage skill of the ai-governance-legal plugin in the claude-for-legal repository.